A wealth manager is reviewing a colleague's valuation of a company and the resulting share price looks implausibly small. The spreadsheet shows no errors, so he needs to know which inputs deserve a second look.

Anthropic's GitHub repository anthropics/financial-services addresses this in the troubleshooting guide for its dcf-model skill, under the heading "Implied price far too low". DCF means discounted cash flow. The guide's first item is to verify that net debt versus net cash is correct, so the reviewer confirms which of the two the company has and how the model treats it. The second is to check whether WACC, the weighted average cost of capital, is too high. The third is to review whether the projections are too conservative. The last is to consider whether terminal growth, the growth rate assumed beyond the projection period, is too low.